A platform administrator at an insurance software firm is drafting onboarding notes for thirty developers. Some of them want the cheapest model for everything, and others never change models at all. She needs one rule that both groups can follow.

The guidance for Claude Code is to match the model to the task. Developers start with Opus for most coding and for other complex, multi-step work. They switch to Sonnet, which costs less than Opus, for lighter, well-scoped tasks. In her notes, redesigning a claims module across many files goes to Opus, while a small, clearly defined edit goes to Sonnet.

To make the change in the terminal, a developer runs `/model`. Her notes should mention that this also saves the choice as the default, and that pressing `s` in the `/model` picker switches for the current session only.